**`io.modelcontextprotocol/logLevel` in MCP requests**

`io.modelcontextprotocol/logLevel` is the field that a Model Context Protocol (MCP) client includes in a request's `_meta` to receive log messages for that specific request, under protocol version `2026-07-28`. Its value is a log level:

```json
"_meta": {
  "io.modelcontextprotocol/logLevel": "info"
}
```

For any request that lacks the field, the server MUST NOT emit `notifications/message`, the notification that carries log messages. The Logging feature that defines this field is deprecated as of the same protocol version.